**Rounds four and five were flat. Is the climb over?**

Not yet. A developer tuning a Claude app against an eval sees the target gain less than the agreed threshold in round four and again in round five. A third such round in a row is the earliest point at which the loop may treat progress as stalled. Had a metric that must hold steady dropped by more than noise, the loop would already have halted and reported, whatever the streak. Both conditions make up the "until plateau" rule in `/claude-api hillclimb`, where the threshold is named delta and the streak length K.